**What's the timeout on a pending tool approval in Claude Managed Agents on Amazon Bedrock? And can I batch my confirmations?**

No timeout, and no batching. In the Amazon Bedrock beta, once a tool call waits for approval, the session keeps waiting with no time limit. The wait ends when your client responds to the confirmation request or interrupts the session. If several calls are pending, send a separate request for each confirmation.

An unlimited wait still carries a risk on Amazon Bedrock AgentCore Runtime, which gives each session its own container. A long wait can outlast that container and the files in it.